The `gateway` provider's `streaming` setting, written in full as `inference.gateway.streaming`, determines whether model replies stream on a self-hosted Claude Managed Agents server that uses that provider. Replies stream in every case except one: the server uses `gateway` and this setting is off. A server on any other provider therefore has to switch to `gateway` before streaming can be turned off.